Self-hosted Claude Managed Agents is available by request, and the request goes to your Anthropic account team. Members of a Claude Console organization that already has access can sign in to the Claude Console at platform.claude.com and switch to that organization.